**Can I ask the tool runner for its current messages?**

*After a streaming `ValueError` I'd like to read `params` off the dead runner and hand them to a new one. I can't find the accessor in Python.*

It isn't there. The beta tool runner in the Claude API's Python SDK (`client.beta.messages.tool_runner(...)`) exposes no `params` read, so the conversation state can't be pulled out after the failure.

Plan for recovery up front by keeping your own list while you iterate. For every stream the runner yields, append the message from `stream.get_final_message()` as the assistant turn. If its `stop_reason` is `tool_use` or `pause_turn`, also append `runner.generate_tool_call_response()` when that value is not `None`; on any other stop reason, stop. When unparseable tool input raises `ValueError`, start a new runner from that list.